**Questions and answers: missing data in a month-end-prep close**

*Does connecting Shopify, Ramp, Expensify, payroll or another ledger change how the close works?*

No. In the month-end-prep skill of Anthropic's Small Business plugin, extra sources mean more systems are reconciled, while five things stay as they were: the reconcile sequence, the P&L (profit and loss) narrative, the format of the close packet (the document that presents the finished close), duplicate detection, and split-transaction handling.

*What does Claude do if one of those sources can't be read?*

It reports the gap. The skill forbids inventing a number, so an unavailable source is identified as unavailable, and that status is written into the close packet.

*Why must the packet describe its own inputs?*

Accountants and lenders receive it. For that reason the skill requires the packet to state both what it was built from and what wasn't available.

*Who benefits from admitting that a source is missing?*

The business owner does, according to the skill. It says the packet's "Not available" line, which names a missing source, protects the owner, and that a packet which silently leaves out a payment processor is worse than one that says it left the processor out. In the skill's example, that line reads: "Not available: Stripe — auth expired Jul 24. Stripe activity is not included in this close."